Before committing to a design, the architect of a dental-lab ordering system asks whether Claude can call the lab's own functions from Microsoft Foundry, where the company's cloud account lives. She also wants to know if a smaller model, such as Claude Haiku 5.5, would lose that ability.

Model choice is no obstacle: custom tools, the tools a developer defines, are available on every Claude model. The platform decides which API carries them.

| Platform | Custom tools available through |
| --- | --- |
| Claude API, Amazon Bedrock, Claude Platform on AWS, Claude Models on Google Cloud (Anthropic managed) | Messages API and Managed Agents |
| Amazon Bedrock (bedrock-runtime), Claude Models on Google Cloud (Google managed), Microsoft Foundry | Messages API |

On Microsoft Foundry, only the Messages API is listed. The lab's functions therefore go in the request's `tools`, calls come back as `tool_use` blocks, and results return as `tool_result` blocks.